Ayesha's agency dedicates one Workspace to a single client. Her code reviews check by eye that every call names that client's profile, and now and then a call slips through without it.

The Claude API can enforce the rule. The `user_profile_id` parameter of Update Workspace (beta organization API) attaches a user profile to the Workspace. From then on, every inference request through that Workspace must name this user profile, and the API rejects a request that names none or a different one.

```
POST /v1/organizations/workspaces/{workspace_id}

{"user_profile_id": "<user profile ID>"}
```

She should update all calling code first, because the step is permanent. The ID can't be replaced or removed, though sending the same ID again changes nothing. The user profile also can't be deleted until every Workspace that has it is archived. The default Workspace can't have a user profile.